Tomás runs the platform team at a logistics firm and is filling in a shared configuration file. One entry needs the complete address his services will post to when they save a new text note for an agent, and the company uses Claude on Google Cloud.

The operation is Create a Memory in the Claude API, which places a text document at a path inside a memory store. On Google Cloud (Anthropic managed), the full URL for that `POST` request is:

```
https://claude.googleapis.com/v1/projects/$ANTHROPIC_GOOGLE_CLOUD_PROJECT/locations/global/workspaces/$ANTHROPIC_GOOGLE_CLOUD_WORKSPACE_ID/invoke/v1/memory_stores/$MEMORY_STORE_ID/memories
```

Tomás has three values to supply: the Google Cloud project, the workspace ID, and the ID of the target memory store, which has the form `memstore_...`. Requests to this address include the beta header `anthropic-beta: agent-memory-2026-07-22`.